**The "Agent Builder" workflow and the Canopy issue**

"Agent Builder" is the GitHub workflow that CLAUDE.md in Anthropic's archived riv2025-long-horizon-coding-agent-demo repository runs to trigger a build of the Canopy demo app. Three actions are listed: create an issue, add a rocket reaction to it, and run the workflow with the issue's number.

```bash
gh issue create --repo KBB99/riv2025-long-horizon-coding-agent-demo --title "[MVP] Canopy Build" --body "Build the Canopy app as specified in BUILD_PLAN.md."
# add a rocket reaction to the new issue
gh workflow run "Agent Builder" --repo KBB99/riv2025-long-horizon-coding-agent-demo -f issue_number=<ISSUE_NUM>
```

These follow the deployment steps, after the runtime is READY and state has been reset.